`url_policy` (TypeScript: `urlPolicy`) is passed to the driver's constructor in Anthropic's manual loop example for the beta browser toolset. A URL policy is a check that you configure and the SDK runs for `navigate`. `MyBrowser` is the example driver class, and `backend` is your wrapper around a browser automation library:

```typescript
const browser = new MyBrowser(backend, { urlPolicy });
try {
  // the loop
} finally {
  await browser.close();
}
```

The `finally` clause closes the driver. Python passes `url_policy=url_policy` and closes the driver with a `with` block.